A due diligence reviewer needs to know whether a competitor list might be missing drugs, without wading through technical notes about how the research ran. In the asset-comps skill's competitive map (Anthropic's GitHub repository anthropics/life-sciences), Gaps is one flat list of what couldn't be found, verified or searched, plus the anomaly flags that affect the reader. Like gaps are grouped into one bullet.

Notes about the run itself, such as which tools or connectors were available, whether it was unattended and what was or wasn't downloaded, go in `iteration_notes` in progress.json. Gaps mentions one in only two cases. Where it limits a stated fact, a clause is added beside that fact. Where it limits how completely competitors were searched, the map names the registries, regions or kinds of source not covered and says what the list may therefore miss.